Quotes from a moving company's estimator keep missing things: a piano needs extra crew, which changes the truck, which changes the price. The estimator runs Claude Sonnet 5 on a fast, cheap setting, and its developer has been piling "be more careful" lines into the prompt.

Shallow reasoning on a complex problem calls first for more effort, the Claude API parameter that trades token spend for intelligence. On Claude Sonnet 5, raise it to `high` or `xhigh` rather than prompting around the weakness.

Prompting is the secondary option. It applies when latency forces effort to stay at `low`, or when a hard workload at `medium` needs finer control. If the quote form must remain at `low`, the developer can add targeted guidance:

```text
This task involves multistep reasoning. Think carefully through the problem before responding.
```